The fetch tool built into Claude Tag (Claude in Slack) isn't subject to domain blocks in an Anthropic-hosted environment. Pages it opens follow the network access setting of the environment, the compute configuration the channel's sessions run in. To keep the tool from opening a blocked host in new sessions, give that environment a network access level below **Full access** that leaves the host out.